**Audit trails for MCP tool calls: which group covers them?**

The Model Context Protocol (MCP) Security Interest Group does, under auditability and observability. Its scope includes requirements for tamper-evident records, meaning records in which later alteration can be detected. Those records are meant to capture two things: what a tool call did, and under what authority it was made. The stated uses are compliance and incident review. Auditability is also one of the layers in the shared threat model of MCP attack surfaces that the group maintains. Proposals or questions on the subject can go to the `#security-ig` channel on the MCP Contributors Discord, which anyone can join.